**Q: My Claude Code background session never moved into a worktree of its own, but the files I want changed live in a linked git worktree. Can Claude edit them from there, and does that include subagents?**

Yes on both counts, since Claude Code v2.1.251. That release allowed Claude to edit files inside a linked git worktree while working in a background session that hasn't moved into a worktree, and it covered the subagents Claude spawns from that session as well.

A background session is a full Claude Code conversation that keeps running without a terminal attached. You dispatch and manage these sessions in agent view, the research-preview screen opened with `claude agents`.